The Abacum plugin's page in the Claude marketplace carries a warning beneath its tool list: "Only use plugins from developers you trust." The page gives its reasons. Anthropic does not control which tools developers make available, and it cannot verify that those tools will work as intended or that they won't change.